To get one figure per day, a script at a subtitle-generation service calls Claude's usage reporting seven times for each week, shifting the start and end dates in a loop.

One request does the same job. The Usage and Cost Analytics API (beta) has an optional parameter, `time_bucket_width`, which takes `1m`, `1h` or `1d`. It cuts every combination of grouped dimensions into buckets of that length, and each row's `starting_at` and `ending_at` become the bounds of its bucket. In the Python SDK:

```python
import anthropic

client = anthropic.Anthropic()

rows = client.beta.organization.analytics.usage.list(
    starting_at="2026-09-01T00:00:00Z",
    ending_at="2026-09-08T00:00:00Z",
    time_bucket_width="1d",
    group_by=["model"],
)

for row in rows:
    print(row.starting_at, row.ending_at, row.group.model)
```

Buckets follow UTC, so a daily row runs from one UTC midnight to the next, whatever the team's local clock says. Buckets without usage yield no rows.